**I'm new to this. Where did Anthropic's own agent harness show up before the Agent SDK?**

It was contained in Claude Code, the agentic coding tool Anthropic launched in 2025, which lets Claude interact directly with a codebase. A harness is the scaffolding that turns a model answering one request at a time into an agent that carries a task through. Anthropic's version inside Claude Code included the loop, tool execution, subagents, context management and the rich capabilities that made it an effective agent. Developers wanted similar machinery for their own agents in various domains, and Anthropic then released the Claude Agent SDK so that teams could build on the Claude Code harness.